A few minutes of waiting resolves two of the puzzling moments in Claude Platform on AWS setup. One comes while AWS provisions the account, when the page displays a static banner reading **Sign-up in progress** and offers no progress bar. The other follows the first API call, when the Claude Console's Usage page can still be empty. A third moment takes a dismissal instead of a wait: the redirect during sign-in might briefly display the message "Not found".